**`service_accounts.create()` in the Claude Python SDK**

`client.beta.organization.service_accounts.create(name=..., description=...)` creates a service account, a non-human member of a Claude Console organization, through the Admin API. It is available from `anthropic` 1.1.0 and accepts only the `org:admin` OAuth credential; an Admin API key is rejected. The `name` is a slug of lowercase letters, digits and hyphens that must be unique in the organization. In the Claude Cookbook run, passing just those two arguments produced an ID beginning with `svac_` and an `organization_role` of `developer`.

```python
service_account = client.beta.organization.service_accounts.create(
    name="ci-research",
    description="Deploy pipeline for the research team",
)
print(service_account.id, service_account.name, service_account.organization_role)
```